**Q: So the written-consent skill in claude-for-legal's corporate-legal plugin refuses to draft anything it flags as a major action?**

It does not refuse on the flag alone. The skill is set up to flag automatically an action that looks like a major one-off, such as an M&A transaction or a financing round, but it says, "That flag is not a block — you can proceed." The flag is a prompt to consider whether a clean draft adapted from precedent is sufficient for that particular action. A major-action consent with no request for same-day signature follows the normal flow. It still carries the "Outside counsel review recommended" flag, which does not cause a hard stop. The separate stop for urgency needs a same-day signature request as well as a major action.